**Decision guide: where a change to the Anthropic SDK for Ruby belongs**

Much of anthropics/anthropic-sdk-ruby is generated from an OpenAPI spec, and its CLAUDE.md guide sorts changes by where they should be made.

*Is a parameter missing, a doc string out of date, or a response impossible for the SDK's models to represent?* Fix the OpenAPI spec. Unrepresentable responses include a missing required field, an unknown enum member and a nullability mismatch.

*Is generated infrastructure broken?* Faults in `lib/anthropic/internal/**` (transport, retries, SSE and multipart handling, coercion) belong in the generator, and fixing them there is preferred over a local patch.

*Does the fix have to be made in a generated file?* Edit the file where the problem lives. The edit is safe, since later generator output is git-merged with custom changes and does not replace them. A collision surfaces as a merge conflict.

*Is it a version number or changelog entry?* Release automation writes those: `CHANGELOG.md`, the version block in `README.md`, `lib/anthropic/version.rb`, `.release-please-manifest.json` and the gem's own entry in `Gemfile.lock`.

*Does it remove or rename a public method or keyword?* Deprecate first, with a forwarding alias plus `warn(…, category: :deprecated)`, and remove later, in step with the other SDKs. Reviewers have to watch for this. CI's `./scripts/detect-breaking-changes` restores the release base's generated tests and `client_test.rb` and re-runs `./scripts/lint` over them, but nothing in lint type-checks `test/`, so the removal goes unnoticed.

*Does it add a user-facing helper?* Such helpers usually come with an example and a `helpers.md` section, using a current public model id. User documentation beyond `helpers.md` is kept outside the repository, so state in the pull request what needs documenting.